# Team memo: settings and platforms that change MCP behavior in Claude Code

Our developers run Claude Code on different platforms and with different environment variables. This memo explains how those differences affect MCP (Model Context Protocol) servers.

**Tool search switched off**

By default, Claude Code uses tool search, and Claude waits for a still-connecting server inside a `ToolSearch` call. Launching this way removes tool search:

```bash
ENABLE_TOOL_SEARCH=false claude
```

Claude then waits with the `WaitForMcpServers` tool.

**Google Cloud's Agent Platform**

A model earlier than Claude Opus 4.5, Claude Sonnet 4.5, and Claude Haiku 4.5 on this platform is another configuration without tool search. Expect `WaitForMcpServers` there too.

**Microsoft Foundry deployments hosted on Azure**

Do not expect `WaitForMcpServers` at the start. The deployment's server-side rejection is something Claude Code can discover only through the API, so Claude opens on the tool-search path. Once Claude Code has moved the deployment to upfront loading, a newly connected server's tools reach Claude on its next request.

**Protocol negotiation (v2.1.323 or later)**

`MCP_PROTOCOL_NEGOTIATION` controls whether Claude Code asks servers about MCP revision 2026-07-28.

- Choose `legacy` to turn the question off.
- Choose `auto` when a stdio server has been upgraded yet keeps connecting on the earlier handshake.
- Avoid `auto` in any session that uses channels, which are MCP servers that push messages into the session. That value can stop channel messages.

Anyone running compatibility mode with `MCP_SDK_GENERATION=v1` gets the earlier handshake for every server, regardless of this variable's value.